**Q: Before I clone the Chat SDK × Claude Managed Agents quickstart, is there anything about my SDK version or my Anthropic organization that could stop the token-by-token streaming from working?**

Both matter. The project needs `@anthropic-ai/sdk` version 1.0 or later, because it depends on `event_deltas`, the token previews on a Managed Agents session's event stream, and on `accumulateManagedAgentsEvent`.

Your organization is the second condition. Token-preview streaming is gated per organization while the 2026-07-01 update rolls out, so a recent enough SDK does not by itself guarantee that your organization has it. The quickstart's `skill.md` covers the gate under the heading "Token previews are gated per org".